Before a performance review, a design lead wants to reread everything a particular teammate posted about a redesign, and also check which messages people sent straight to him. He needs to filter by who wrote a message and who received it.

The slack-search skill in the partner-built Slack plugin (GitHub repository anthropics/knowledge-work-plugins) lists three user filters for Slack searches:

```
from:<@U123456>   messages from a specific user, by ID
from:username     messages from a user, by Slack username
to:me             messages sent directly to you
```

`U123456` is a placeholder for a real user ID. The lead can find the teammate's posts with either `from:` form, depending on whether he has the ID or the Slack username. Adding `to:me` returns messages sent directly to him.